Nadia runs a two-person team that builds a checkout tool for small shops. She uses Claude for much of her coding and wants it to work from the card network's current developer material, so that she can stop pasting pages into the chat by hand.

The plugin that fits is Mastercard Developers, listed in the Claude marketplace at claude.com/marketplace/plugins/mastercard-developers. Its listing sums it up as "Up-to-date Mastercard APIs, docs, and guides" and says that it connects an AI assistant to Mastercard's developer platform. That connection is what Nadia is missing: the assistant reaches the platform itself.

To get it, she opens the Mastercard Developers page in the marketplace and selects "Add to Claude", a link that opens in a new tab.